**Self-test: tool use on the Claude API, with answers**

**1. A response contains a `tool_use` block for your own `get_weather` tool. What comes next?**
Your application runs `get_weather` with the input in the block, returns the output to Claude in a `tool_result` message, and continues the conversation. A user-defined tool is executed by your code.

**2. The weather service times out. How do you tell Claude?**
Mark the tool result with `"is_error": true` and write an error message that explains what went wrong, such as "Weather service timed out." Claude, speaking generally across models, will typically acknowledge the error and then attempt another approach or ask for clarification.

**3. Claude requests several tools, and you use async tools. One call is slow. What do you send for it?**
All results for the response go back in one `user` message, and the slow call's entry in that message is a running result. Its actual outcome is delivered in a later message.

**4. You declared only the code execution tool, Anthropic's server-side sandbox for running code, yet Claude ran a shell command and edited a file. Where did those abilities come from?**
They come with the tool automatically. Declaring code execution gives Claude `bash_code_execution` for shell commands and `text_editor_code_execution` for creating, viewing and editing files.

**5. Claude wrote a file in the code execution container a week ago. Can a new request work with it?**
Yes, if the request reuses that container. Containers persist for 30 days and can be reused across requests: keep `container.id` from the earlier response and pass it as `container` on the new request.